**Q: A coworker saves her Claude in Chrome prompts as skills, but I still have the classic side panel. What's my way of saving a prompt?**

In the classic side panel of the Claude in Chrome extension, you save a successful prompt as a shortcut instead of a skill. Look below the prompt that worked and click the shortcut icon there. A shortcut can also be scheduled, which suits a recurring job such as reviewing tomorrow's calendar each evening. Your coworker's method is the one for people who aren't on the classic side panel: she asks Claude to save the prompt as a skill, then triggers it by typing "/" and selecting it.